You opened Anthropic's Verification Portal to apply for Enterprise Frontier Safeguards (beta) and found a setup button, for example **Set up organizations** or **Accept terms**, where the application should be. Your company is eligible already, so continue with Finish setup. If you did get the form and submitted it, read the result. Being told that the organization isn't eligible yet means nothing was sent and no decision follows. The status that confirms a submitted application is **In review**.